**`until_done()` in the Anthropic Python SDK**

`runner.until_done()` returns the final message from a tool runner, the beta helper that automates Claude's tool-use loop. It is meant for cases where the intermediate messages don't matter. Create the runner with `client.beta.messages.tool_runner`, passing the model, token limit, tools and messages. Here `get_weather` and `calculate_sum` are tools defined elsewhere with the `@beta_tool` decorator.

```python
client = anthropic.Anthropic()
runner = client.beta.messages.tool_runner(
    model="claude-opus-5-6",
    max_tokens=1024,
    tools=[get_weather, calculate_sum],
    messages=[{"role": "user", "content": "What's 15 + 27?"}],
)
final_message = runner.until_done()
```